A proposal that runs past its page limit gets truncated or rejected, and padding works against a bidder too. Evaluators go through many responses in one sitting, so a concise one that addresses the criteria is more pleasant to score, which translates into real points. These are the reasons behind two instructions, "Respect the page limit exactly" and "Do not pad," found in the drafting reference of the grant-rfp-writer skill in Anthropic's Small Business plugin. The reference treats the limit as a constraint on what to include.